On his first week, a junior engineer is told the team tracks its work in Asana and that Claude Code can reach it. He wants the quickest way to get connected, and he wants to know whether he will have to repeat the process every morning.

Setup of the Asana plugin for Claude Code is needed only once. The fastest path is to run this command inside Claude Code and follow the steps it prints:

```
/asana-setup
```

The manual route has three steps. First, he creates an Asana OAuth app in the Asana developer console and copies its Client ID and Client Secret. Second, he adds the Asana V2 MCP server to Claude Code with `claude mcp add` in his terminal. Third, he authenticates by approving Asana's consent page in the browser and verifies with `/mcp` that `asana` is listed as connected.